Shortened session length, the setting that caps how long Claude users in an organization stay signed in, is enabled in a Console account with these steps:

1. Log in to the Console account as an Admin.
2. Go to the Security page.
3. Locate the Policies section.
4. Click "Enable" next to Shortened session length, then select a duration from the dropdown.
5. Confirm by clicking "Enable."

Any existing session older than the chosen duration expires immediately.